**Design note: a request builder for an MCP agent on message threads**

*Context.* Our agent calls the Claude Messages API in a long loop, uses MCP servers and a container with skills, and runs on message threads. This beta feature (header `message-threads-2026-08-12`) stores the conversation server-side after a create request, so continue requests send only new messages.

*Frozen configuration.* At thread creation we capture one configuration and attach it to every request unchanged. It contains the fixed fields we use out of the full set: `model`, `tool_choice`, `thinking`, `context_management`, `output_config`, the top-level `cache_control`, the container's `skills`, `mcp_servers` apart from authorization tokens, and the betas in the `anthropic-beta` header. The beta set is easy to overlook, so no code path may add a beta midway through a thread.

*Values the thread never keeps.* MCP server URLs, MCP authorization tokens, and the container `id` are not stored by the API. The builder therefore includes `mcp_servers` and `container` on each request that uses them. Tokens live outside the frozen configuration, because a new token is allowed from one request to the next.

*Alternative considered.* The SDK thread helper resends fixed fields each turn and withholds `system` and `tools` from continue requests automatically. Our builder reproduces both behaviors.

*Paused turns.* On `stop_reason: "pause_turn"`, incoming user input waits in a queue, as the API rejects a `user` message at that point. The builder continues from the paused response's `id` with `"messages": []`. A 404 on that request triggers a new create request holding the full conversation, paused response and all.

*Out of scope.* We do not enable Resumable Messages (beta). Turning it on would require revisiting stop handling, since requests with it follow other steps after `max_tokens`, `server_timeout`, or `pause_turn` stops.